An app name, a slash, a version number and a parenthesized URL make up the label that an integration should attach to its requests for Claude Code usage metrics:

```text
User-Agent: YourApp/1.0.0 (https://example.com)
```

Sending this line gives Anthropic help in understanding usage patterns. The placeholder values get replaced with the integration's own. It is the `User-Agent` header, recommended when building on the Claude Code Analytics API.